# Token Weather: a context forecast above the Claude Code prompt

Token Weather is a Claude Code mod kept in the GitHub repository anthropics/claude-code-playground, in the folder `claude-code/mods/token-weather`. A mod is a plugin with a hooks module that can change what Claude Code does and draw its own UI. Of the three mods in that repository, Token Weather is the smallest: a single hooks module that reads real usage figures and draws one line, a live forecast of the context window in the band above the prompt.

The README gives this example of the line:

```text
 ☂  Showers  67% of context  134.4k / 200k   last turns ▁▂█  ▲ +98.3k last turn
```

Read from left to right, it holds a weather icon and word for how full the window is, the percentage used, the tokens used out of the window, a chart of the last 12 turns in block characters, and the amount the last turn added.

Five forecasts cover the range of use. Below 25% the band says ☀ Clear, from 25–49% ☁ Cloudy, from 50–74% ☂ Showers, from 75–89% ☇ Storm, and from 90% up ↯ Compact soon. These icons are single-width text symbols. The first version used emoji, which were missing from the test terminal's font, and the text symbols line up in any terminal font.

Three hooks do the work. `session.start` takes a first reading so that the band appears before the first turn. `turn.complete` takes a reading after every main-loop turn and skips subagent turns. `ui.render` with `{component: "AbovePrompt"}` draws the band as one line.